**Existing customer must prove ownership mid-connection. What's the sequence?**

*I'm new to account linking. A customer with a password account signs in with Claude while adding our connector, and the email address matches. If that match needs a login first, where do I go from there?*

Hold on to Claude's request, the authorization request that Claude sent your server, and ask the person for a new login. What follows depends on the account they log in to:

- **The matching account:** link it, then continue at your permission screen, where the person allows Claude access.
- **Any other account:** don't link it.

A successful login isn't enough for linking; it has to be a login to the account whose email address matched. This applies to signing in with Claude, which is a beta service.